**Q: This one's odd: my own camera feed in a Zoom Video SDK web app appears way down the page instead of inside its tile. Did I break something?**

The troubleshooting guide in the Zoom plugin for Claude puts this down to a mismatch between your container's CSS or DOM structure and the elements that the SDK inserts. The fix has two parts. Use `video-player-container` as the mount for SDK video, and give its child `video-player`, `canvas` and `video` elements an explicit size:

```css
video-player-container video-player,
video-player-container canvas,
video-player-container video {
  width: 100%;
  height: 100%;
  display: block;
}
```

The guide lists this among pitfalls that came up in production-style transfers from a custom waiting room to a main session.